Putting an API key only in `.env` is not enough for the assistant-ui × Claude Managed Agents quickstart, since `ant apply` ignores that file. Anyone using a key therefore exports `ANTHROPIC_API_KEY` and adds it to `.env` as well (made with `cp .env.example .env`), where the app picks it up. A single step can cover both the SDK and the CLI instead, because they use the same login:

```bash
ant auth login
```